Ruth reviews the same household every quarter and doesn't want to repeat which system holds its main portfolio. The alts-brief skill in Anthropic's Claude for Financial Advisors plugin has Claude offer to save her choice. Once she names the book of record, the offer opens Claude's reply, before its first read to that platform, even if she also gives a different name to search. She pastes this text into **Settings → General → Instructions for Claude**:

```
For the [household] household, treat [system] as the book of record for the liquid book and IPS target. Don't ask me to choose again for this household.
```

The pasting is hers to do. Claude can't write those settings, so the skill tells it never to offer to save the choice itself or to say it has.